The `credentialHelper` executable of a Claude Desktop on 3P plugin marketplace, which prints the credential used to fetch that marketplace, runs with no arguments. It isn't told which marketplace it runs for, so each credential needs a separate helper. Claude Desktop gives the executable `HTTPS_PROXY` and `HTTP_PROXY` values for the marketplace's host. If the server that issues the token needs a different proxy, that proxy has to be set inside the executable.